**Closing a date range for chat project analytics**

To cover all of February 2026 in a Claude chat project report, the range must end on 2026-03-01, because the closing UTC day is excluded. That boundary cannot fall after today or more than 366 days past the start. With no boundary given, today is fixed at the first page and kept throughout pagination. The parameter is `ending_date`, which works only alongside `starting_date` on the Claude API's beta Get Chat Project Usage endpoint (Claude Enterprise, `read:analytics` scope).

```
GET /v1/organizations/analytics/apps/chat/projects?starting_date=2026-02-01&ending_date=2026-03-01
```